A company on Claude Enterprise with no device management tooling, or with developers working on unmanaged machines, can still control Claude Code centrally. The policy lives in the admin console at Organization settings > Claude Code > Managed settings, where an Owner or Primary Owner writes it. Nothing has to be pushed through MDM: clients signed in to the organization pull the configuration when they start and check for changes every hour. This delivery method is called server-managed settings.